**Q: So the sensitivity step sweeps every possible weight combination?**

It doesn't. The trade-study-report skill in the Claude for Manufacturing plugin tells Claude to vary a trade study's criterion weights across a plausible range. It defines that as the range a reasonable reviewer would actually consider, and it explicitly excludes "the full space of every mathematically possible combination." The test for including a weighting is whether a sensible reviewer might hold it. The questions that the analysis then answers, such as whether the winner changes and where it flips, are all asked within that plausible range.